**Halting JavaScript that Claude is running**

How you halt Claude's JavaScript in Claude Code's experimental Code Mode depends on timing. As long as Claude is still producing a response or waiting on the code, the `Esc` key ends it. Once the response is over and the code lives on in the background, you select it in the task list and press `x`. Stopping the code can leave its subagents, shell commands, and MCP calls alive, and the same select-and-`x` step ends those. The command that opens this list is `/tasks`.